**Claude Tag and Zero Data Retention**

Claude Tag, the product that lets Claude work in Slack channels, retains two kinds of data: channel memory and session transcripts. As a direct result of that retention, Claude Tag is not available to organizations that have Zero Data Retention (ZDR) enabled. An admin evaluating Claude Tag should check whether ZDR is turned on for the organization.